Bootstrapping a memory system for Claude Fable 5 means filling the model's store of notes from history that already exists. The developer asks the model to review past sessions, have subagents extract themes and lessons, and save them to a chosen location, which replaces `[X]` in this prompt:

```text
Reflect on the previous sessions we've had together. Use subagents to identify core themes and lessons, and store them in [X]. Make sure you know to reference [X] for future use.
```